`CreateZoomVideoSDKObj()` is the first of four startup steps in the partner-built Zoom plugin's complete Zoom Video SDK Linux bot example. It returns the SDK object, which is then initialized, given a delegate for event callbacks, and joined to a session.

```cpp
IZoomVideoSDK* sdk = CreateZoomVideoSDKObj();

ZoomVideoSDKInitParams init_params;
init_params.domain = "https://zoom.us";
init_params.enableLog = true;
init_params.logFilePrefix = "bot";
init_params.videoRawDataMemoryMode = ZoomVideoSDKRawDataMemoryModeHeap;
init_params.shareRawDataMemoryMode = ZoomVideoSDKRawDataMemoryModeHeap;
init_params.audioRawDataMemoryMode = ZoomVideoSDKRawDataMemoryModeHeap;
sdk->initialize(init_params);

sdk->addListener(new BotDelegate());

IZoomVideoSDKSession* session = sdk->joinSession(ctx);
```

Here `ctx` is a `ZoomVideoSDKSessionContext` filled in before the join.